A restaurant group's HR generalist gets a question from a kitchen manager about whether a certain role should be paid overtime. The case looks borderline, and he would like a quick yes or no.

The `employment-legal` plugin in Anthropic's Claude for Legal has a jurisdiction-aware skill for wage and hour questions, invoked with the question in place of the bracket:

```
/employment-legal:wage-hour-qa [question]
```

According to the plugin's README, wage/hour Q&A cites the rule but flags close calls for human review. He should expect a citation and, if the matter is a close call, a flag rather than a final ruling. The README follows this with a warning: "Classification decisions have consequences." Like every output of the plugin, the answer is a draft for attorney review, so a lawyer verifies it and makes the decision.